**Writing tests for my Claude client. When a request runs out of server time, should I mock a 200 or an error?**

Mock both, and treat the 200 as the main case. With Resumable Messages enabled (beta, header `resumption-2026-10-08`), a Claude API request that reaches the server timeout ends in an HTTP 200 response with `stop_reason: "server_timeout"`. The server timeout is how long the API works on one request: 60 minutes by default, or the value of `server_timeout_minutes`.

Don't assert on exact timing, because the stop sometimes arrives earlier than that value. A `timeout_error` response appears in only two situations: the request has no new output, or the API can't stop it cleanly.